**My chat UI fires an event whenever the user types something. How do I get those messages into a running Agent SDK session in TypeScript?**

Put a small queue between your interface and the Agent SDK. Streaming input, the mode that keeps one session open for several messages, takes an async generator as the `prompt` of `query()`, and the queue feeds that generator. It has three parts:

- `pushMessage()`: your interface's input handler calls it for each message the user sends.
- `closeInput()`: the handler calls it when the user closes the chat.
- `userMessages()`: the async generator that reads the queue and yields `SDKUserMessage` objects.

Start the session with `query({ prompt: userMessages() })`. Whenever the queue is empty, the generator waits until a message arrives or the chat closes.